To get connector usage for one specific day from the Claude API, a Claude Enterprise organization with a `read:analytics` key names that day in UTC, written as YYYY-MM-DD, and no earlier than 2026-01-01. The single-day selector should not be sent together with `starting_date`, the parameter for ranges; a request picks one or the other. On the beta Get Connector Usage endpoint this selector is the optional `date` parameter:

```
GET /v1/organizations/analytics/connectors?date=2026-04-15
```